Streaming is an option of the tool runner, the beta helper in the Claude SDKs that runs your tools when Claude calls them and manages the request/response cycle. With streaming enabled, each iteration of the runner yields a stream object covering one API call, and you iterate that object to receive its events. The resulting code has two levels: turns on the outside and events on the inside. In Python it looks like this:

```python
for message_stream in runner:
    for event in message_stream:
        print("event:", event)
```